# Test plan: a tool-using agent moving up the Sonnet line

**Scope.** An agent built for Claude Sonnet 5 will run on Claude Sonnet 5.5 first and be evaluated on Claude Sonnet 5.6 afterward.

**Baseline for Claude Sonnet 5.5.** The previous Sonnet remains in service. It shares the Claude Sonnet 5 tokenizer, 1M context window, 128K max output and prices of $2 input and $10 output per million tokens, except that cache reads cost $0.10. Adaptive thinking is on by default. Effort defaults to `high` and the levels are recalibrated, so quality evaluations are rerun at each level the agent uses.

**Cases for Claude Sonnet 5.5**

| Case | Expected result |
|---|---|
| Send a forced `tool_choice`, which compels a tool call | 400 error |
| Reuse a thinking block (the model's saved reasoning) with another model or conversation | Not supported, because blocks are tied to both |
| Run computer use on the Claude API or Google Cloud | Requires `computer_toolset_20260801` |
| Name Claude Opus 4.8, Claude Opus 4.7 or Claude Sonnet 5 as the advisor in the advisor tool | Rejected |

These four cases are breaking changes from Claude Sonnet 5. The fifth is the 400 returned for `thinking: {type: "disabled"}`.

**Cases for Claude Sonnet 5.6.** Each of these applies equally to Claude Opus 5.6.

| Case | Expected result |
|---|---|
| Use the `computer_20251124` computer use tool | Unavailable, including on Amazon Bedrock |
| Depend on 300K batch output | Unavailable |
| Request fast mode | Unavailable unless the docs list it for the model |

**Exit criterion.** No production code path relies on a capability marked rejected or unavailable for its target model.